# Test plan: an internal wrapper around Claude Tag channel updates

**System under test.** A Python SDK helper that changes Claude Tag settings, which control whether Claude is on in Slack and how it behaves. It calls the Claude Tag API, a beta (header `experimental-claude-tag-2026-10-21`) for Claude Enterprise organizations only.

**Case 1: disable one channel.**

```python
import anthropic

client = anthropic.Anthropic()

channel = client.beta.organization.claude_tag.slack_channels.update(
    "slch_011CZkZmRt4vNq8sHbYw2KdX",
    settings={"enabled": False},
)
```

Expected: Claude is off in the channel, and no other setting has moved. The test must not look for inherited values in the response, which carries stored settings only. A C# or Go port spells the field `Enabled`.

**Case 2: drop the channel's instructions.**

```python
channel = client.beta.organization.claude_tag.slack_channels.update(
    "slch_011CZkZmRt4vNq8sHbYw2KdX",
    settings={"instructions": None},
)
```

Expected: the returned channel has no instructions, and only inherited instructions apply there.

**Case 3: one bad setting among good ones.** Expected: the API stores none of the request's settings. The rule is identical for workspace updates, so the helper never reports partial success.

**Case 4: clear a protected value.** Expected: `400`. Two stored values trigger it. One is the reply mode, meaning how Claude takes part in a channel. The other is an environment that is a restricted runner pool, a pool that an organization owner chooses in claude.ai and that only some members may use.

**Case 5: the lookup finds nothing.** The helper lists channels by Slack's workspace and channel IDs and gets an empty list. Expected: it tells the operator that, in a Slack Enterprise Grid, the channel should first be sought under the Grid's ID. Otherwise the channel needs to be set up, which gives it an `slch_` ID.